Priyanka leads a small backend team. Her laptop is old, and she doesn't want a long coding job with Claude competing with her editor and video calls. She also wants to know whose computers would do the work if hers didn't.

A Claude Code cloud session fits this need. It is a Claude Code session that runs on cloud infrastructure instead of the user's machine. There are two places it can run. By default, it runs on infrastructure that Anthropic manages. If her organization has a self-hosted environment and the session is routed there, it runs in that environment instead.

Priyanka can start one in a browser at claude.ai/code. Cloud sessions are available on Pro, Max, Ultra, and Team plans, and to Enterprise users whose seat includes Claude Code.